A tool's output such as `"72°F and sunny"` can go back to the Claude Messages API as a plain string. The string is wrapped in a block, and the block is placed in the `content` array of a `user` message. That message comes right after the `assistant` message whose `content` array holds the tool call, a `tool_use` block. The wrapper for the string is a `tool_result` block:

```json
{"role": "user", "content": [
  {"type": "tool_result", "tool_use_id": "toolu_abc123", "content": "72°F and sunny"}
]}
```